**Can I write an assertion that every stop has a resumption token once Resumable Messages is on? It would simplify my Claude client a lot.**

Don't, because the assertion will fail in normal use. Resumable Messages (beta) doesn't promise a token for each stop. A compaction request never gets one. A short response might come back without one, and other conditions can prevent a token too, so you can't fully predict the cases from the request. Give the client a branch for the tokenless case instead. At a `max_tokens`, `server_timeout` or `pause_turn` stop, you can recognize it by a `resumption` field of type `unavailable` in `stop_details`.